**What happens when a non-streaming Claude API call takes too long in Python**

Ten minutes is how long the Anthropic Python SDK waits, by default, for a non-streaming request to the Claude API. A request that passes the limit has timed out. The SDK's default is to send a timed-out request again up to two times, giving three attempts in total. The exception class that signals a timeout is `APITimeoutError`.